**Q: The Claude extension for Chrome won't let me sign in. I have a work account, so it should be on automatically, right?**

Not necessarily. On Team and Enterprise plans, confirm with your admin that the Claude in Chrome extension is enabled for your organization.

For any install or sign-in failure, also work through these steps:

- Verify that you have an active paid subscription: Pro, Max, Ultra, Team, or Enterprise.
- Clear your browser cache and cookies for claude.ai.
- Sign out of your Claude account, then sign back in.

Those three steps apply on every paid plan, while the admin check is specific to Team and Enterprise.